The product lead at a language-tutoring company wants software to process the audio of one-to-one Zoom lessons. Her tutors say an extra attendee in a two-person lesson would be distracting, so she asks her engineers whether the software has to show up as a third participant.

With a Meeting SDK Linux bot, it does. The meeting-bots guide in the partner-built Zoom plugin (anthropics/knowledge-work-plugins) describes the meeting-sdk/linux skill as covering the visible bot join flow, and its recording chain has the bot join as a visible participant.

The guide names a different skill for her case: **zoom-rtms** is the alternative when you need invisible media access instead of a visible participant bot. Her engineers should therefore start from zoom-rtms, and keep meeting-sdk/linux for projects where a bot that appears among the participants is acceptable.